**Q: Our company locked Claude Code down so I can't add my own MCP servers. I still need one for my project. What should I do, or what exactly should I ask IT for?**

If `claude mcp add` says managed settings allow only MCP servers that plugins provide, your organization has set `strictPluginOnlyCustomization` to `true` or to a list containing `mcp`. You can install a plugin that provides the server yourself. Otherwise, ask your administrator for one of these:

* Distribute the server in a plugin.
* Provide it through the `managedMcpServers` managed setting, which is an option if it's a remote HTTP or SSE server.

Putting the server in `~/.claude.json` or `.mcp.json` won't help, because Claude Code doesn't load servers from those files under this setting.